A Console Admin API key is the stored secret that lets a program manage a whole Claude Console organization. It is deleted on the Admin keys page in the Claude Console, at https://platform.claude.com/keys/admin-keys. When you replace a key of this kind, deletion is the last step, after the new key exists and your program's calls succeed with it.